Loading the body of a skill is something Anthropic's Managed Agents platform does through one of its built-in agent tools. The shopping agent from the commerce-agents repository is deployed with five skills, so its manifest keeps that one tool enabled and leaves every other built-in agent tool off. The tool in question is `read`.